The operations engineer for a car-rental voice assistant usually writes a nightly script to clear stale versions and half-finished uploads from versioned buckets. She is about to do the same for the bucket that holds Claude safety data.

For customer-owned storage in Enterprise Frontier Safeguards (EFS), a Claude Platform beta, the setup file already adds lifecycle rules for this housekeeping on the Amazon S3 bucket:

- Old versions under `slab/` and `media/` are deleted after 3 days.
- Incomplete multipart uploads are stopped after 7 days.
- Inventory reports expire after 14 days.
- Leftover delete markers are removed.

Those rules cover both jobs that her script was meant to do, within the prefixes listed. Separate lifecycle rules in the same file handle the expiry of Transcripts and Safety Case files.